`path` is the address of a memory inside a Claude Managed Agents memory store (public beta). A memory is a single text file with a `mem_...` ID and a ceiling of 100KB, and many small files are preferred to a few large ones. This Python call creates one at `/formatting_standards.md`:

```python
client.beta.memory_stores.memories.create(
    store.id,
    path="/formatting_standards.md",
    content="All reports use GAAP formatting. Dates are ISO-8601...",
)
```